`drop_block` is the Claude API behavior that discards replayed `thinking` blocks that no longer match the conversation that produced them, instead of failing the request. It belongs to the preserved-thinking check on models such as Claude Fable 5.2. A developer has to opt in to it. Without that choice, an enforced check answers a mismatched block with its default, a 400 error.